Six subsections come after the safety analyses (9.4.4) in a protocol drafted with Anthropic's clinical-trial-protocol skill. Baseline Descriptive Statistics is 9.4.5 and Planned Interim Analyses is 9.4.6. Sub-Group Analyses takes 9.4.7, while Tabulation of Individual Participant Data takes 9.4.8. Exploratory Analyses follows at 9.4.9, and Missing Data Handling is numbered 9.4.10. All of them belong to Section 9.4, Statistical Analyses, which the skill in the anthropics/life-sciences repository writes during Step 4, titled Clinical Protocol Operations and Statistics.